Aiko builds an iPhone app for a chain of climbing gyms and wants Claude to launch it on a simulated phone after reworking the booking screen.

The fit is a local thread in Projects in Claude Code, a public beta on Pro, Max, Ultra, Team, and Enterprise plans. A project gives each task its own thread, and a thread that runs on her computer through Remote Control can run her app in the iOS Simulator pane. One condition applies: to use the simulator pane, Remote Control has to be turned on from the Claude desktop app on a Mac.

On her Mac, with Claude Code v2.1.302 or later, Aiko sets the desktop app's Remote Control dropdown to **Continue and start new sessions** or **Only start new sessions** and adds the app's folder to the **Folders** list. She then asks for the task with **Work in a local folder**.